Employees who want Claude to work with what is in Slack can bring that context into Claude and then act on it directly. The piece that makes this possible is the Slack MCP in Claude Enterprise, as Anthropic describes it in "Re-engineering how a global enterprise builds itself," its case study of how Salesforce uses Claude.